**Capping in-session token growth from file reads and API responses**

When most of an agent's context window consists of large file reads or API responses, and those results are re-fetchable, the developer's goal is to stop the token count from climbing during the session. For agents built on Anthropic's API, the Claude Cookbook "Context engineering: memory, compaction, and tool clearing" (March 20, 2026) shows how to cap that growth with `clear_tool_uses`. It belongs to tool-result clearing, where old results are dropped and the record of each call is kept.